**Naming question, possibly a silly one: I put `name: test123` on an SSO issuer for our self-hosted Claude Managed Agents server. Where will that string turn up?**

It turns up in two places. The server uses `name` as the label for that issuer in its log lines. It also records the value as part of the creator of each resource, so the string ends up in stored data too.

The field is required in every `auth.issuers` entry, the list of OpenID Connect issuers that the server accepts, and it has no default. Something like `workforce` or `contractors` tells a later reader of logs or creator records far more than `test123` does.